**Where and when to send `self-hosted-2026-12-01`**

`self-hosted-2026-12-01` belongs in the `anthropic-beta` header of requests to four read routes under `/cma-server/` in self-hosted Claude Managed Agents 0.20.0:

```
sessions/{id}/sandbox
sessions/{id}/egress
environments/{id}/sandbox_options
admin/model_requests/{message_id}
```

Each of these returns a `400` error without it. Add the value to each such request individually and keep it out of your client's defaults. Deployments coming from 0.17.0 or earlier should add it only after the upgrade.